**Q: We have an existing process map in Lucid that needs a new step in the middle and lanes showing who owns what. My understanding is that the Lucid plugin for Claude can edit maps as well as create them. Correct?**

Correct. The `lucid-create-flowchart` skill in the Lucid plugin for Claude both creates and edits Lucid flowcharts and process maps. Its description specifically includes inserting steps, ownership swimlanes (the lanes showing who owns what) and reorganizing branches, so both of your changes are within its scope. The plugin's listing says to use this skill when the requested view shows process steps and decisions.